**Q: There are two Airwallex connectors listed and I figured either would do for chasing invoices. Does it matter which one I pick?**

A: It does matter, because the two are not interchangeable. The connector named airwallex reaches the production account at `mcp.airwallex.com/mcp`, while airwallex-developer provides the sandbox plus docs. Anthropic's small-business plugin declares the production one. If an owner connects the developer connector by mistake, every figure it returns is sandbox data rather than the business's real invoices. For that situation the plugin's invoice-chase skill gives Claude a short instruction: say so and stop.